**From Claude's argument dictionary to keyword arguments**

There is a mismatch to bridge when executing a tool that Claude has requested through the Claude API. Claude's arguments come as a dictionary in `tool_use.input`, where `tool_use` is the response block that requests the call. A Python tool function such as `get_current_datetime`, however, expects keyword arguments and not a dictionary. Placing two asterisks before the dictionary spreads its entries into keyword arguments, which is Python's unpacking syntax.

```python
get_current_datetime(**tool_use.input)
```